**Writing workflow clients that tolerate change**

Dynamic workflows in Claude Managed Agents (beta, header `managed-agents-2026-04-01`) expose some behavior that is fixed and some that may change. A durable client separates the two.

**Open sets of values.** A run ends with `workflow_run.status_ended`, whose `result.type` is currently `completed` (the workflow finished, which says nothing about whether the work passed), `stopped` (by the agent or through session archival, unspecified) or `error` (the run couldn't finish). More values may be added; an unfamiliar one is a run that ended in some other way.

Error types are open as well. `timeout_error` reports an expired run lifetime, `thread_limit_error` a run over its thread limit, and `program_error` a failed workflow. `unknown_error` covers a server unable to continue, one of the server's further workflow limits being exceeded, or a session terminated by an unrecoverable error. An unrecognized error type still sits under `result.type: "error"` and should be handled as a generic failure.

**A conditional field.** Only the error variant has `result.error`:

```
{"type": "error", "error": {"type": ..., "message": ...}}
```

Looking for `error` directly on the `status_ended` event finds nothing. The `message` is brief, server-written and free of run content, so it can go into logs.

**Current behavior without a promise.** The `phases` list, which may be empty, holds the stages the workflow declares. Today it is complete, and phases run in sequence, one at a time, none twice. A client shouldn't depend on that. It pairs ends with starts using `phase_started_id`, allows several phases to be open, accepts a started phase missing from the list, and expects that some listed phases may never start. Those send no events, even when the run completes.